As a client-side tool, the Claude API text editor tool is executed by the developer's application, in the developer's environment. The work is split in two. A supported model such as claude-opus-5-6 produces a `tool_use` content block, which is a request to view or modify a file. The application then carries out the read or the edit and sends the results back so that the conversation can continue. Until the application acts on the request, the file is neither read nor changed.